Blocking curl and keeping Claude Code away from a project's `.env` file and `secrets/` folder across an organization takes three rules in the `deny` array under `permissions`, deployed in `managed-settings.json`:

```json
{
  "permissions": {
    "deny": ["Bash(curl *)", "Read(./.env)", "Read(./secrets/**)"]
  }
}
```

These rules aren't airtight. The curl rule is checked against the command in the form Claude writes it. The two read rules stop file tools and recognized file commands such as `cat`, while some Bash commands, like `grep -r` run from the containing directory, can still read a covered file.